Changing the model or effort level of a local Claude Code session from your phone or browser doesn't involve the terminal's picker or slider. Over Remote Control you type the value directly after the command, as in `/model sonnet` or `/effort high`. The same argument style applies to `/color`, `/rename`, and `/fast`, although sessions in server mode or the Desktop app turn on fast mode through a switch at claude.ai/code rather than `/fast on`.